**`vercel.json` in the Vercel self-hosted sandbox quickstart**

`vercel.json` is the deployment configuration for the Vercel self-hosted sandbox quickstart in anthropics/claude-quickstarts. It carries two settings for the webhook function, `api/webhook.ts`. One is `maxDuration: 60`. The other is `includeFiles`, which makes the runner source ship along with the function. The runner is `runner/runner.mjs`, the script that the function uploads into each Vercel Sandbox it creates for a claimed managed-agent session.